**Q: The company I'm analyzing has several business lines. What goes into its profile when Claude uses the competitive-analysis skill from anthropics/financial-services?**

Step 3 of the skill profiles the target company in a table with seven rows: revenue, growth, gross margin, profitability, customers, retention and market share.

Since yours has multiple segments, Claude also adds a breakdown by segment. The skill's template uses these columns, shown here with one of its sample rows:

```
| Segment | Revenue | Rev YoY | Rev % | EBITDA | EBITDA YoY | Margin |
|---|---|---|---|---|---|---|
| Seg A | $25.1B | +26% | 57% | $6.5B | +31% | 26% |
```

YoY means year over year, and `Rev %` is the segment's share of revenue. Corporate costs are noted if applicable.